**A conversation between two engineers about Claude on Amazon Bedrock**

Priya had been asked to budget a service that calls Claude Sonnet 4.5 on Amazon Bedrock, and she brought her draft to Tomás.

"I copied the rates from Anthropic's model price table," she said.

Tomás pointed out that Bedrock is a partner-operated platform, so the cloud provider issues the invoice. "The official numbers come from AWS, at aws.amazon.com/bedrock/pricing/. The same arrangement holds for Claude Models on Google Cloud (Google managed), whose prices Google posts at cloud.google.com/vertex-ai/generative-ai/pricing#claude-models."

She asked whether every cloud option worked that way.

"No. Anthropic operates Claude Platform on AWS, Claude Models on Google Cloud (Anthropic managed) and Claude in Microsoft Foundry, and those three are billed through a marketplace."

He then asked which endpoint type she had assumed. Starting with Claude Sonnet 4.5, Haiku 4.5 and Opus 4.5, he explained, Bedrock offers two. A global endpoint routes requests dynamically for maximum availability. A regional endpoint guarantees that data routes through specific geographic regions, and it carries a 10 percent premium over global.

"Our only stated goal is uptime," Priya said.

"Then global fits, and the premium stays out of your budget. On the Google-managed platform, multi-region and regional endpoints would add that same 10 percent. The first-party Claude API is global by default and prices its data residency options separately."

Before leaving, he added a setup warning: the implementation details for Bedrock endpoint types differ depending on whether the code calls `bedrock-mantle` or `bedrock-runtime`.